**Covering the angles Claude might skip**

Market conditions, individual performance, organizational changes and customer feedback could each matter when a sales team's performance fell 30% in the last quarter. Asked only to explain the decline, Claude may not look into these areas on its own. Writing them into the prompt as steps to follow forces Claude to consider them, and this use of explicit steps is what prompt authors call process steps.